`CLAUDE_CODE_MAX_CONCURRENT_SUBAGENTS` is the environment variable that sets how many subagents may run at once in a Claude Code session. Without it, a default applies, and Claude Code 2.1.349 changed that default from 20 to 64. On a machine with 4 GB of memory or less, the default from that version is 32. Setting the variable picks a different limit.